Two separate scripts run a cookbook publisher's pipeline. One submits long chapter requests in bulk, and a second, written later by a colleague, submits follow-up jobs for chapters that stopped early. Only the first script was set up for the beta feature.

Both need the same setup. Resumable Messages, the beta feature that lets a paused turn continue from a token, requires the `resumption-2026-10-08` beta header each time a Message Batch is created on the Claude API. That covers the original batch and every later batch that resumes a turn. When the scripts use the SDK, they call the beta batch methods.

The header doesn't replace the per-request setting. Each chapter request on `claude-sonnet-5-6` still carries `resumption` in its `params`, and the follow-up script adds the token:

```json
"resumption": { "type": "enabled", "token": "Er0BCkYIBxgC..." }
```